`clear_tool_inputs` controls whether tool result clearing (`clear_tool_uses_20250919`) also removes the parameters of tool calls. Its default is `false`: the Claude API clears only the tool results, and Claude's original tool calls remain visible. Enabling the option clears the call parameters together with the results. Tool result clearing is a context editing strategy, in beta under the `context-management-2025-06-27` header. In Python, the enabled form is:

```python
{
    "type": "clear_tool_uses_20250919",
    "clear_tool_inputs": True,
}
```